**I assumed every Claude Code setting is on equal footing and any key can be used anywhere. True?**

Not quite, on two counts. First, Claude Code settings have an order of precedence, so they are ranked. Second, some keys are managed-only. The Claude Code settings reference covers both topics: it explains precedence and includes every managed-only key. For a platform team rolling Claude Code out to an organization, the Claude Academy AI-native SDLC playbook places this reference near the start of its rough rollout order, directly after the organization setup guide and just before server-managed settings.